Gamma, a plugin in the Claude marketplace, generates designed content from either prompts or notes, according to its listing there. The listing names three features of that output: smart layouts, customizable themes and AI visuals. Its wording is that Gamma "generates beautifully designed content from prompts or notes." The content in question covers presentations, documents, social media posts and websites.